**Q: Am I right that the Zoom Phone SMS write scopes are tied to just one call, the one that posts a message?**

Yes. Among Zoom's classic OAuth scopes, `phone_sms:write` and `phone_sms:write:admin` each have a single associated API, Post SMS message. That is how they appear in `classic-scopes.md`, the scope reference in the Zoom plugin from Anthropic's `knowledge-work-plugins` repository. Their descriptions sound broader than that one call: `phone_sms:write` is "View and manage your Zoom Phone SMS information", and `phone_sms:write:admin` is "View and manage all users' Zoom Phone SMS information". The APIs for fetching SMS sessions and messages are listed under other scopes, such as `phone_sms:read`.